**Q: Got a case ID. How do I fetch just that case from the Claude platform's beta Compliance API?**

Use Get Review Case, which reads one review case. Put the ID in the path in place of `{case_id}`:

```
GET /v1/compliance/review/cases/{case_id}
```

It is the single-case counterpart to List Review Cases, `GET /v1/compliance/review/cases`, which returns the cases of every organization that the API key can reach. Keep it separate from Respond to Review Case, which adds `/respond` to the same path and uses `POST`. The `GET` call reads the case, while the `POST` call sends your conclusion and closes it.